**When the result keeps getting lost in the chat**

Marisol coordinates volunteers at a food bank. She asks Claude for a prototype of a sign-up page and dreads scrolling through a wall of code between messages to find the latest version.

What she wants is an artifact. Artifacts are the outputs a person creates with Claude, such as a document, a deck, a design, a dashboard or a prototype. An artifact takes shape in a dedicated window alongside the conversation, ready to use and refine, instead of sitting in the chat as a long block of code or text.

Claude creates one when a request calls for something that stands on its own, meaning something to edit, reuse or share rather than read once. To make sure she gets one, Marisol adds a sentence to her request: "Create this as an artifact."